**Q: I want Claude to turn plain-English questions into SQL and show its reasoning. What order should the parts of the prompt go in?**

The Claude Cookbook guide "Text to SQL with Claude" (published September 23, 2024) builds its chain-of-thought prompt, which has Claude reason in steps before answering, in five parts. A role line comes first, then the database schema, worked examples, the user's question, and the output instructions. In Python:

```python
prompt = f"""You are an AI assistant that converts natural language queries into SQL.
Given the following SQL database schema:
<schema>
{schema}
</schema>
Here are some examples of natural language queries, thought processes, and their corresponding SQL:
<examples>
{examples}
</examples>
Now, convert the following natural language query into SQL:
<query>
{query}
</query>
Within <thought_process> tags, explain your thought process for creating the SQL query.
Then, within <sql> tags, provide your output SQL query.
"""
```

The schema, examples and question each sit inside their own XML tags.